**Q: My workflow is short and the UI never changes. I only care about speed. Opus 4.7 is still the pick since it scores highest, yes?**

For that case Anthropic pointed elsewhere. Its May 13, 2026 article "Best practices for computer and browser use with Claude" suggested trying Claude Sonnet 4.6 instead of Claude Opus 4.7 for simple, well-defined workflows where low latency is the highest priority.

For Claude 4.6 models in the same scenario, the article recommended disabling thinking. The conditions matter: Anthropic described both choices as adequate for short, predictable tasks where the UI is consistent and the workflow is known.